Input artifacts are the documents or images that an eval case feeds to the Claude app under test in the `/claude-api hillclimb` workflow. They are declared on that case's row in `results.jsonl`, the file with one line per case per rep. The full report viewer then renders each one above the first user turn of the transcript, while the lite report does not render them. A PDF input looks like this on the row:

```json
"attachments": [{"kind":"pdf","ref":"baseline/inputs/case_3.pdf","alt":"source doc"}]
```